**What does /account-research do in Claude Cowork?**

I saw the command in a list. What is it, and where does it come from?

**Answer:** /account-research is a skill that ships with the Sales plugin for Claude Cowork. Give it a company or a person, and it researches that subject and returns actionable sales intel. The skill comes pre-structured: it is already arranged to pull CRM history, public signals and notes together into a single page.

To use it, add the Sales plugin. If an admin manages plugins at your company and Sales isn't available yet, you can still get an account brief by asking for one in a regular prompt, which works without the plugin.